Message Batch results, the per-request outcomes produced by Claude's Message Batches API, are available for 29 days. The period is counted from the batch's creation, not from the moment that processing finishes. A batch is a group of Messages API requests processed asynchronously, and in the TypeScript SDK its results are read with `client.messages.batches.results()`. Any output that is needed beyond those 29 days should be read and saved within the window.